"Paid social drove 41 leads at USD 18 each, down from USD 31 last month" puts the number first and gives its baseline, which "paid social performed well" does not. A line like "Some campaigns underperformed" is unusable because it names no campaign, product, channel or customer, and jargon an owner wouldn't say is also ruled out. Sections appear only when they have real data, and one with nothing to report says "No material change." These writing rules, applied with `reference/output_template.md`, belong to the growth-pulse skill in Anthropic's Small Business plugin.